# How to use the full 1M context window on your own machine in Claude Code

Follow these steps when Claude Code shows a notice that begins "This session is on auto, which now autocompacts near 400k tokens instead of 1m to lower the cost of long sessions" and you want the conversation to grow further before it is compacted. The notice means that your auto-compact window, the fill level at which Claude Code compacts, is on the `auto` setting at 400K. That default applies to current models with a native 1M window: the Fable models, Sonnet 5 and later, Haiku 5.5, and Opus 4.7 and later.

1. **Weigh the cost.** Earlier compaction makes later requests smaller, so opting out gives up that token saving in long sessions.

2. **Look at the current value.** Run the command with no argument. If you resumed the conversation, wait until Claude has replied once before you check.

   ```text
   /autocompact
   ```

3. **Set the larger size.**

   ```text
   /autocompact 1M
   ```

   Compaction now runs at about 967K tokens. On your own machine, Claude Code saves the size for later sessions on that model version.

4. **Deal with idle time.** A conversation that you leave idle can still compact below the size you set. To prevent that, turn off idle compaction, which is governed by the `idleCompaction` setting.

5. **Check again after a model upgrade.** Run `/autocompact` with no value whenever you switch to a newer model. Your 1M choice was saved for one model version, and Anthropic continues to evaluate `auto` and can set a different window for future models.

To undo the change, run `/autocompact auto`, which returns the current model to the window tuned for it.